# Four misconceptions about recovering from customer-owned storage errors

Each belief below concerns Admin API requests for Enterprise Frontier Safeguards (beta) with customer-owned storage, where a workspace is attached to a bucket that your organization owns.

**"After a partial save, resending will apply my changes twice."** When a workspace response says that some changes might have been saved and others not, the remedy is to read its message and then send the identical request. Whatever was already saved isn't repeated. A create request that returns `workspace_created_incomplete` is a separate case and shouldn't be resent.

**"The message is only informational."** It can name a step that has to come before the resend, which is setting `safeguards_storage` to `none`. If searching your code for that name finds nothing, check the language: Java and PHP use `safeguardsStorage`, and C# and Go use `SafeguardsStorage`.

**"A refused `transcripts_storage` bucket blocks the whole attach until it's fixed."** For any of the errors that refuse that bucket, you can drop `transcripts_storage` and send the rest of the request. Acceptance attaches only `safeguards_storage`. Acceptance isn't certain, though. A `transcripts_storage_required` response means that you need a bucket able to receive Transcripts and Safety Cases, or that you should contact your Anthropic account team.

**"If a Google Cloud Storage key can't be restored, I should start over with a new bucket right away."** Contact your Anthropic account team before that, whether you can't set the original default key back or you want another key. Do so before registering a new bucket with a new name and applying a new setup file from a new empty folder.